`limit`, `next_page` and `page` work together to paginate two Claude Enterprise Spend Limits API endpoints: `GET /v1/organizations/spend_limits/effective` and `GET /v1/organizations/spend_limit_increase_requests`. A response holds at most `limit` rows plus `next_page`, an opaque cursor. Copy that cursor, exactly as received, into the `page` parameter of the following request. Keep going until a response has `next_page` set to `null`.

```text
GET /v1/organizations/spend_limits/effective?limit=20
GET /v1/organizations/spend_limits/effective?limit=20&page=page_...
```